**Fetched a Claude Enterprise spend limit by ID and amount is null. Unlimited?**

You can't conclude that from this row. `GET /v1/organizations/spend_limits/{id}` in the Claude Enterprise Spend Limits API returns a configured spend-limit row, and there a `null` `amount` tells you one thing only: no numeric spend limit is set.

To find out whether the member is unlimited or restricted to their plan's included usage, read the member's effective row from `GET /v1/organizations/spend_limits/effective`. That row holds the limit resolved for the member, and its values are unambiguous: `null` means unlimited, while `"0"` means the member can't use Claude beyond the plan's included usage.